**Decision guide: which file and which chart in the Claude Financial Data Analyst**

The Claude Financial Data Analyst, a chat application among Anthropic's Claude Quickstarts, takes uploaded files and can answer with interactive charts. A user faces two choices: what to upload and what kind of chart to request.

**Will the file be accepted?**

- A text or code file, such as .csv, .txt, .md, .html or .py, can be uploaded.
- An image can be uploaded.
- A PDF can be uploaded if it is a regular PDF with text. If the PDF is a scanned document, the application does not support it.

**Which chart fits the question?** Claude can generate six chart types, based on the context and the data analyzed, and a user can also request a specific visualization. The README pairs each type with a purpose.

| If the question concerns | The matching chart is |
|---|---|
| Time series data and trends | Line chart |
| A comparison on a single metric | Bar chart |
| A comparison of multiple metrics | Multi-bar chart |
| Volume or quantity over time | Area chart |
| A breakdown into components | Stacked area chart |
| A distribution | Pie chart |

The bar and multi-bar charts differ in the number of metrics compared. The area chart shows an amount over time, while its stacked form breaks data down into components.

**What if the input is a picture?** Image uploads and charts can be used together. The README's example is a pie chart that shows what is most common inside a picture.